# Code Review: A TypeScript MCP Client That Assumes `CallToolResult`

This TypeScript client declares the MCP Tasks extension (`io.modelcontextprotocol/tasks`) on its `tools/call` requests. The review applies SEP-2663 (created 2026-04-27, Final), a historical record that the current MCP specification overrides where they differ.

```typescript
async function finishToolCall(result: { resultType: string }) {
  return result as CallToolResult;
}
```

**The cast is unsafe.** A client that has negotiated the extension MUST be ready for either `CallToolResult` or `CreateTaskResult`, the handle for a task that is polled for its eventual result. The two are told apart by `resultType`, a field introduced by SEP-2322, to which the Tasks extension adds `"task"`:

```typescript
type ResultType = "complete" | "input_required" | "task" | string;
```

Servers MUST set `"task"` on a `CreateTaskResult` and MUST NOT set it on any other result type, so the check below is sufficient to detect a task.

```typescript
async function finishToolCall(result: { resultType: ResultType }) {
  if (result.resultType === "task") {
    // pollToCompletion is this project's own helper
    return pollToCompletion(result as CreateTaskResult);
  }
  // handling of "input_required" omitted here
  return result as CallToolResult;
}
```

**The public contract can stay.** Callers that expect `CallToolResult` need no change, because the client can drive polling internally and surface only the final, completed result.

**Polling pace.** The helper SHOULD honor the task's `pollIntervalMs`, a suggested interval in integer milliseconds that keeps clients from overwhelming the server. The field is optional and MAY change during the task's lifetime, so read the latest value instead of caching the first one.

**Other request types.** If a `CreateTaskResult` arrives for an unsupported request type, the client MUST treat it as an invalid response.